"How much padding is around that button?" a front-end developer named Wen keeps asking the designer of a grocery app's checkout prototype. The designer wants Wen to find the measurements himself without risking an accidental change to the screens.

Sharing the Claude Design prototype with "Can view" access solves this. A viewer opens the design, clicks any element to read its size, spacing and colors, and runs a clickable artboard (one screen on the canvas) with Play. A viewer can't change anything.

If Wen should also be able to flag problems, the designer picks "Can comment" instead. That level includes everything a viewer can do, plus comments on the elements he clicks. Both levels are set through Share, and Wen needs a Claude account to be invited.